More than 15 million developers worldwide use IntelliJ IDEA, PyCharm and the other IDEs made by JetBrains, by the count in Anthropic's case study of the company. When JetBrains first brought an outside company's coding agent directly into those IDEs, it did so without asking developers to add a plugin or take out another subscription. That first third-party agent was Claude Agent.